Mapping a client's holdings to a model portfolio needs a real model to score against, and an assumed one does not qualify. A connected BlackRock Advisor Center is the first place to get it, supplying the lineup of models and the holdings of the one chosen. Without that connection, the advisor's own model definition is used. With neither, the mapping is skipped and Claude tells the advisor so. This order is set by Step 3 (Model-Portfolio Mapping) of portfolio-rebalance-review, a skill in the Claude for Financial Advisors plugin from Anthropic.